The Anthropic account team is where a Claude Platform company takes three questions when its end users (people outside the company who use the product or service) can't direct or prompt the model. The first is how the zero data retention (ZDR) eligibility check applies. The second is how to separate traffic, and the third is how many user profiles the company needs. These come in addition to classifying each offering in the product.